**Why bother keeping notes on past CA fingerprints for an MCP tunnel when I can print the current one anytime?**

A proxy can use an old certificate authority (CA) that the fingerprint command doesn't print. Before revoking a CA on a Claude Enterprise MCP tunnel, add the old fingerprint from your records to the in-use list in either case:

- A CA replacement failed or is unfinished, or a CA was lost, and a proxy (one on an added host counts) might still serve the old server certificate.
- An install that has ever connected prints nothing, or prints a fingerprint an Owner can't find under **Certificates**.

Without a record in such a case, revoke nothing and contact your Anthropic account team. Research preview tunnels need release 3.0.0 or later.